Every few weeks Rafael ships an update to the Claude Code plugin that his data engineering group uses. Some updates fix a bug, some add a feature, and one will break how people use it, so he has to decide which part of the release number to raise.

The `version` field in the plugin's `plugin.json` manifest uses semantic versioning, written MAJOR.MINOR.PATCH. The plugin-dev manifest reference assigns each part a meaning. MAJOR marks incompatible API changes or breaking changes. MINOR marks new functionality that is backward-compatible. PATCH marks bug fixes that are backward-compatible.

The reference's examples show the progression: `"0.1.0"` indicates initial development, `"1.0.0"` is the first stable release, `"1.2.3"` is a patch update to 1.2, and `"2.0.0"` is a major version with breaking changes. Rafael raises PATCH for the bug fix, MINOR for the feature, and MAJOR for the breaking update.